`stop_details` shows when a stopped Claude response has no resumption token under Resumable Messages, a Claude API beta feature. At a `max_tokens`, `server_timeout` or `pause_turn` stop without a token, it contains a `resumption` field of type `unavailable`. SDK spellings differ. In C# and Go the names are `StopDetails` and `Resumption`, while Java and PHP name the outer field `stopDetails`.